Priya, a freelance travel writer, works with Claude Opus 5. She is researching a piece about a festival whose lineup was announced in July 2026, and she wonders how far the model's knowledge reaches.

Claude Opus 5 was trained on data up until May 2026. That is its knowledge cutoff, the date at which its training data ends. A July 2026 announcement comes after it, so Claude Opus 5 may not be aware of the lineup and may not have accurate information about it. The cutoff is specific to this model and should not be borrowed from its neighbors: Claude Opus 5.5 runs to June 2026, and Claude Sonnet 5 and Claude Fable 5 stop at January 2026. For the July details, Priya should confirm them from the festival itself.